Oksana maintains an embedded firmware project with slow builds, and she wanted control over how long shell commands run from Claude Code could take. She was also revising onboarding notes that walked new hires through a step-by-step prompt for connecting outside tool servers.

Claude Code 0.2.108, released on May 13, 2025, was relevant to both jobs. It introduced two environment variables for bash timeouts, `BASH_DEFAULT_TIMEOUT_MS` and `BASH_MAX_TIMEOUT_MS`, covering the default and the maximum.

That release also deprecated the MCP wizard interface, the interactive setup for adding MCP servers, in favor of other MCP commands. One such command, added in version 0.2.36 (April 2, 2025), adds a server from a JSON string:

```bash
claude mcp add-json <n> <json>
```

Oksana rewrote her notes around the commands and dropped the wizard steps.